**Before restarting, check where your sessions are held**

A restart is destructive for a self-hosted Claude Managed Agents server that keeps its state in memory: the agents you defined, their sessions, and the history of those sessions are all erased. Memory is where that data goes unless you've arranged otherwise, because a server starts out without any persistent store for it. The component that gives agents, sessions, and session history a stored home is the server's database, which you have to set up.